Making a public Slack channel private deletes none of the data Claude Tag stores on Anthropic's side, and Claude keeps responding there. Claude archives the channel's earlier sessions, which means it stops using them but keeps their transcripts. The channel's notes stay with the channel. Workspace notes that Claude saved from the channel while it was public stay shared.